**What exactly lands in an `instanceof Anthropic.APIError` branch?**

*I'm building an error-rate dashboard on the Anthropic TypeScript SDK and want to know what that one check counts.*

It counts three kinds of failure: connections that couldn't be made, 4xx and 5xx error responses, and `APIUserAbortError`, which is thrown when your own code aborts a request. You may want to chart that last group separately, since nothing failed on the network or at the API.

The check misses a plain `AnthropicError`. That class is the parent of `APIError`, and it signals that the SDK itself failed. One example is the SDK refusing to send a long non-streaming request. Give such errors a path of their own:

```typescript
function recordFailure(err: unknown) {
  if (err instanceof Anthropic.APIError) {
    console.log("APIError", err.status);
  } else {
    console.log("other failure", err);
  }
}
```